During cleanup, the maintainer of an autocomplete tool for customer emails finds `fast-mode-2026-02-01` in the shared HTTP client. It was added to get quicker replies from Claude Opus 5. Most traffic now goes to Claude Fable 5.2, and the question is whether to delete the line, keep it, or fear it.

That string is the beta header for fast mode, which a request selects with `speed: "fast"`. Claude Opus 5 offers fast mode in research preview and needs the header. Claude Fable 5.2 supports `speed: "fast"` in Messages API requests on the Claude API with no header at all.

Leaving it in does no harm, since Claude Fable 5.2 requests that still send the header keep working. If any fast mode traffic still reaches Claude Opus 5, those requests must keep it. Once everything runs on `claude-fable-5-2`, the line can be removed.